Looking at what a directory holds, reading only a chosen range of lines, swapping one piece of text for another, adding text at a particular line and creating a brand-new file are everyday editing jobs. Together with viewing a whole file, they make up the capabilities of the text editor tool that is built into Claude for use with the Claude API. The developer's application has to implement each capability, since Claude supplies only the schema for requesting it.